**The schema that `@beta_tool` generates**

The `@beta_tool` decorator in the Anthropic Python SDK inspects a function's arguments and docstring and extracts a JSON schema representation of the tool. Take `sum(left: int, right: int)`, whose docstring reads "Adds two integers together." and has an `Args:` block describing each argument. The result is:

```json
{
  "name": "sum",
  "description": "Adds two integers together.",
  "input_schema": {
    "additionalProperties": false,
    "properties": {
      "left": {
        "description": "The first integer to add.",
        "title": "Left",
        "type": "integer"
      },
      "right": {
        "description": "The second integer to add.",
        "title": "Right",
        "type": "integer"
      }
    },
    "required": ["left", "right"],
    "type": "object"
  }
}
```